**Is the credit risk model at Pacific Community Ventures basically Claude scoring the loan applicants?**

No. The predictive credit risk model that Pacific Community Ventures (PCV) was building at the time of the Claude case study is entirely its own. It is a machine learning classifier, not a large language model, and it is trained only on PCV's historical inclusive lending data. That choice was deliberate. "It is designed for us, by us, with us," said CEO and President Bulbul Gupta. "We did not want a financial model trained on what traditional finance considers successful, because that would bring in exclusion to the very entrepreneurs we exist to include." Claude's planned role is in a separate underwriting co-pilot that supplies inputs to the classifier.